**Is there something that runs my tools for me?**

*Tired of writing the call-tool, send-result loop. Does the Anthropic Python SDK have a helper?*

Yes: `client.beta.messages.tool_runner()`. This method automatically calls tools that you defined with `@beta_tool()`, the decorator that turns a Python function into a tool. It returns a `BetaToolRunner`, which is an iterator. Each iteration yields a new `BetaMessage` instance from one API call, so an ordinary `for` loop drives the exchange and shows you each message.

```python
from anthropic import beta_tool

@beta_tool
def sum(left: int, right: int) -> str:
    """Adds two integers together."""
    return str(left + right)

runner = client.beta.messages.tool_runner(
    max_tokens=1024,
    model="claude-sonnet-5-6",
    tools=[sum],
    messages=[{"role": "user", "content": "What is 9 + 10?"}],
)
for message in runner:
    print(message)
```

Here `client` is your SDK client.